The Claude Code SDK was straightforward for Zencoder to integrate, according to Anthropic's case study on the AI coding agent company. The case study credits the SDK's industry-standard patterns, particularly its support for MCP, which Zencoder had already adopted. It adds that the SDK's "clean, well-documented APIs" let Zencoder's team skip integration challenges and go straight to building features for its agent platform.